**Five questions developers ask about OpenTelemetry support for Claude**

The Claude API and the Anthropic SDK can trace Messages API requests, tool uses and Managed Agents sessions with OpenTelemetry (OTel), a vendor-neutral observability standard. A *trace* records one request through your system, and a *span* is one step in that trace.

**Do I need a particular Claude model to get traces?**
No. OpenTelemetry is available on every model, so `claude-haiku-4-5-20251001` and `claude-opus-5-6` are equally eligible. What varies is the combination of platform and API.

**Can I trace Messages API requests wherever I run Claude?**
Yes, on all seven supported platforms: the Claude API, Claude Platform on AWS, Claude Models on Google Cloud (Anthropic managed), Amazon Bedrock, Amazon Bedrock (bedrock-runtime), Claude Models on Google Cloud (Google managed) and Microsoft Foundry.

**Is Managed Agents tracing just as widespread?**
It is narrower. Tracing of Managed Agents, where your application sends messages to a session and an agent works in turns, is listed for three platforms only. They are the Claude API, Claude Platform on AWS and Claude Models on Google Cloud (Anthropic managed).

**I call the Claude API directly. What do I get?**
Both kinds of tracing. On the Claude API, OpenTelemetry covers the Messages API and Managed Agents, each on all models.

**My company uses Microsoft Foundry. What should I plan for?**
Plan for Messages API traces, which Microsoft Foundry supports on all models. No other API is listed with OpenTelemetry support there, so don't count on Managed Agents session spans from Foundry.